`claudeAiImport.enabled` is the setting that turns on history import in third-party (3P) deployments of Claude Desktop. The feature was added in v1.28929.0 (2026-08-11). With the value `true`, users could open Settings > Import and bring in a Claude.ai data export, terminal Claude Code sessions, and Cowork, Code, and Chat sessions. Those Cowork, Code, and Chat sessions could come from other Claude installs on the same computer or from an app data folder that the user chose.